# Worked example: starting the Kotlin MCP weather server on Windows

Priya works on Windows and wants to build the weather server from the Model Context Protocol (MCP) quickstart with the MCP Kotlin SDK.

Before typing anything, she looks at her client. The Kotlin server uses MCP protocol version 2025-11-25, in line with the latest stable release of the SDK. Her client supports that version too, so it can connect; a client limited to 2026-07-28 could not.

In PowerShell she creates the project:

```powershell
md weather
cd weather
gradle init
```

At the prompts she chooses **Application** as the project type and **Kotlin** as the language. A teammate on macOS runs `mkdir weather` in place of `md weather`, and another skips the terminal and creates the Kotlin application with the IntelliJ IDEA project wizard.

With the build file replaced, Priya writes the Ktor client that will query the National Weather Service API:

```kotlin
val httpClient = HttpClient(CIO) {
    defaultRequest {
        url("https://api.weather.gov")
        headers {
            append("Accept", "application/geo+json")
            append("User-Agent", "WeatherApiClient/1.0")
        }
        contentType(ContentType.Application.Json)
    }
    install(ContentNegotiation) {
        json(Json { ignoreUnknownKeys = true })
    }
}
```

She reads it back line by line. Requests default to `https://api.weather.gov`, accept `application/geo+json`, identify themselves as `WeatherApiClient/1.0`, and carry a JSON content type. `ContentNegotiation` is installed with a `Json` instance that has `ignoreUnknownKeys` set to `true`.

Whenever she wants to compare her files with a finished version, she opens the complete code at https://github.com/modelcontextprotocol/kotlin-sdk/tree/main/samples/weather-stdio-server.